# Maintenance schedule for a nonprofit's Claude AI use policy

This schedule is for the admin of a Claude Team or Enterprise organization once staff invitations have been sent and the policy announced. It follows Claude Academy's guidance for nonprofits.

**At one week**
- Go to Organization settings > Members and resend every invitation that is still pending.
- Open Analytics, reached from your user menu, to learn who has begun using Claude.
- Set a calendar reminder to review the policy in 90 days.

**At 90 days**
- Review the policy.

**Sooner, when any of these happens**

| Trigger | What it looks like |
|---|---|
| Anthropic changes how it handles data | A release note, notification or updated document describes a change |
| A new connection involves sensitive records | You want to connect a system holding client or donor data |
| The policy has a gap | Staff bring the policy owner the same question repeatedly and the policy has no answer |

**Watching for the first trigger**

The second and third triggers arise inside your own organization, but a change at Anthropic has to be noticed from outside. Follow the Help Center release notes and read in-product notifications. For the underlying documents, click Subscribe to updates on the Anthropic Trust Center, and keep watch on the Privacy Center and the Commercial Terms. For most Team plans, the Commercial Terms accepted at signup are the organization's agreement with Anthropic.